# Release-day log: publishing a plugin build and reading it back

*Notes from an engineer who ships an organization-owned plugin through the Claude Enterprise Plugins API.*

**09:10.** Fetched the plugin with `GET /v1/organizations/plugins/{plugin_id}`. Its `served_version_pinned` field is `true`; it reads `false` until a plugin is pinned and `true` from then on.

**09:25.** Uploaded a build that declares `"version": "v1.4.0"`. Now `latest_version_id` holds a new `pluginver_` ID and `served_version_id` holds the old one. The plugin's `manifest_version` still shows the earlier label, because that field, along with `display_name`, `description`, `content_scan`, `components`, and `reach`, describes the version members are served.

**09:40.** Promoted the build. The label reads `1.4.0`, since one leading `v` or `V` is removed. A teammate suggested matching releases on it, and I declined. The value is not unique, and it turns `null` for a string like `latest` that has no leading digit, for more than 64 characters, for characters outside ASCII letters, digits, `.`, `+`, and `-`, or when no version was recorded. The upload is accepted in any of those cases.

**09:45.** The change of served version moved `updated_at`. Becoming pinned moves it as well, and storing a version normally does, though a waiting version moves it when it becomes served and not necessarily earlier.

**11:00.** Gave a pilot group its own installation setting, and `updated_at` stayed put. Shares and scan-only changes leave it alone too.

**14:30.** Read `content_scan` directly for that reason. A never-scanned version returns `null`; ours returns an object with `status`, `assessment`, and `reason`. It describes one scan: the newest completed one, if any, even while a later scan is `processing` or `errored`.